**Who Decides How Much the Model Thinks? Three Claude Models Compared**

Claude models differ in how a developer controls the reasoning that happens before an answer, and three models that are all callable today illustrate the range.

Claude Haiku 4.5, the previous-generation Haiku, puts the decision in the developer's hands. It uses manual extended thinking, in which the request sets a thinking allowance through `budget_tokens`. The `effort` parameter does not exist on this model. It is still served, with a 200K context window and at most 64K output tokens.

Claude Sonnet 4.6, a previous-generation Sonnet, supports adaptive thinking, and adaptive is the recommended mode for it.

Claude Haiku 5.5 goes further: adaptive thinking is its only thinking mode, and it is active without being requested. The control moves to `effort`, which accepts levels from `low` through `max` and is `medium` when left unset. Sending `budget_tokens` to Claude Haiku 5.5 produces a 400 error. Thinking can be turned off with this `thinking` value:

```
{type: "disabled"}
```

Claude Haiku 5.5 accepts that value only at effort `high` or lower, so it cannot be combined with `max`.

Two further behaviors of Claude Haiku 5.5 concern what happens to the thinking afterward. The text of the thinking is not included in a response by default, and a developer who wants a view of it sets `display: "summarized"` to receive summaries. The second behavior is called preserved thinking: when an application sends earlier thinking blocks back in a later request, any edit to earlier turns invalidates those replayed blocks. Code written for Claude Haiku 4.5 that rewrites its history and replays thinking breaks on this rule.